The head of sales at a small software vendor is preparing a quarterly review. She suspects that prospects keep pushing back on the same points and that several customers want the same feature, but the evidence sits in dozens of calls recorded with tl;dv, an AI notetaker and meeting recorder.

For sales and customer-facing work, the listing for the tl;dv connector for Claude suggests four kinds of request. Reviewing sales calls has the example "What objections came up across our discovery calls this quarter?" Tracking customer requests is shown as "Which customers asked for SSO in the last 60 days?" To follow a deal end to end, the listing offers "Summarize every call in the Contoso deal from first touch to now." Writing up user interviews uses "Pull the themes from this month's customer interviews." The first two prompts match her two suspicions directly.